Claude can turn a resume and a set of target jobs into a career plan. The person states their career goals, provides the resume, and pastes links to the job postings they are aiming for. Claude compares the resume with those roles and lays out skill gaps, timelines, people to contact and specific next steps. In Claude Academy's example, a UC Berkeley sophomore supplies postings for an Associate Product Manager role, a Product Designer role and a UX Researcher role, and Claude plans a path toward all three.